**Briefing: Networking and Interview Preparation in Recruiter BFF**

*Subject.* Recruiter BFF (RBFF) is a job search plugin in the Claude marketplace. It includes eight skills, the named components that carry out its tasks: job-search-setup, find-jobs, evaluate-role, your-materials, application-tracker, contacts, interview-guide-engine and job-search-automation. This briefing looks at two of them, contacts and interview-guide-engine, as the plugin's listing describes them.

*Networking.* The contacts skill helps a user find and use the people who can help their job search. It works from the user's LinkedIn connections export, which it matches to the companies the user is pursuing. For each person, it picks one next move.

*Interviews.* When a user mentions an upcoming interview or screen, interview-guide-engine is the skill that applies. It combines a job posting with the user's own background to build a role-specific interview guide. The guide is not a one-time product, since the skill keeps it current round by round.

*Wider context.* The listing's summary of RBFF also says that the interview guide comes from the user's own background, and it adds that a story bank keeps the user's best answers. Beyond interviews, the listing credits the plugin with finding fresh roles, tracking applications, and helping with the user's resume and LinkedIn.